Grammar cache invalidation in structured outputs depends on what part of a JSON schema changes. The Claude API compiles each schema into a grammar and caches it, and on Claude Mythos Preview and models numbered 5.5 or lower, a change to the schema's structure invalidates that cache. An edit limited to `description` fields leaves the cached grammar valid.